The AEFRM brief is an example of a concrete design spec for Claude Sonnet 5, written for a supplement brand's desktop landing page. It calls for a cold monochrome atmosphere and rules out bright accent colors. Layout uses clear horizontal sections, a centered max-width container, and generous margins. Type is a square, angular sans-serif with wider letter spacing, and buttons are flat with subtle hover changes. The brief ends by limiting color:

```text
Color palette should stay within this range:
#E9ECEC, #C9D2D4, #8C9A9E, #44545B, #11171B.
```